Swapping out a whole clause is the last resort when marking up a SaaS agreement. It is allowed only where the counterparty's wording is so distant that small edits would read worse than a fresh draft, and the transmittal must disclose it, for example: "We've replaced §8.2 rather than marking it up because the changes were extensive." Smaller options come first, in ascending order: a word ("twelve (12)" to "twenty-four (24)"), a phrase ("paid by the Buyer" to "paid and payable by the Buyer"), a restructured subclause, then a sentence. This ladder is from claude-for-legal's saas-msa-review skill, published by Anthropic.